**Q: My bot usually asks the advisor once, sometimes twice, then finishes. A teammate wants to add `caching` to the tool. Worth it?**

Leave it off for that workload. Advisor-side caching, enabled by `caching` on the definition of the Claude API's advisor tool (beta), stores the advisor model's transcript so later calls in the same conversation can read it. With two or fewer advisor calls per conversation, the cache write costs more than the reads save.

Break-even comes at roughly three calls, and the return improves from there. A long agent loop that keeps going back to the advisor is where to enable it. Short tasks like yours should run without it. Counting `advisor_message` entries in `usage.iterations` per conversation shows which case you have.